**Retiring the key of a decommissioned service**

After a service is shut down, its Anthropic API key can be deactivated and given a label that records why. In the Claude Admin API, deactivating and renaming both go through the same operation, the API key update. It needs the key's `apikey_...` ID, the status `"inactive"` and the new name. Python SDK releases from August 26, 2026 on expose it as `client.beta.organization.api_keys.update()`:

```python
client.beta.organization.api_keys.update("apikey_...", status="inactive", name="Retired billing worker")
```